Data that users provide, and the chats and coding sessions they allow to be used, are among the training data sources that may contain personal data. One privacy safeguard involves users directly: they are encouraged not to process personal data with the products and services. Anthropic offers that encouragement in its explanation of model training for consumer Claude plans such as Free, Pro and Max, which also covers Claude Code use by those accounts.